**Quick one: group ID or user ID first in the Python SDK's Claude Enterprise group membership calls?**

It depends on the call, because the two are mirror images. `add` takes the group as its positional argument and the user as the keyword `user_id`. `remove` takes the user positionally and the group as the keyword `rbac_group_id`.

```python
client = anthropic.Anthropic()

client.beta.organization.rbac_groups.members.add(
    "rbac_group_01UvWxYzAbCdEfGhIjKlMn", user_id="user_01AbCdEfGhIjKlMnOpQrSt"
)

client.beta.organization.rbac_groups.members.remove(
    "user_01AbCdEfGhIjKlMnOpQrSt", rbac_group_id="rbac_group_01UvWxYzAbCdEfGhIjKlMn"
)
```

The ID prefixes make a swap easy to spot in review: `rbac_group_` leads in `add`, and `user_` leads in `remove`. Both methods live in the Anthropic SDK's beta namespace, need an Enterprise Admin API key with `write:rbac_groups`, and return 400 for groups that your identity provider manages (`scim`).